A consultant named Marek builds admin tooling for three clients. One is a Claude Enterprise organization, one uses Claude Platform through the Claude Console, and one has HIPAA readiness enabled. He would like to ship the same script to all three, one that looks up a plugin marketplace by its ID.

Only the first client can run it. The lookup uses Get Plugin Marketplace (`GET /v1/organizations/plugin_marketplaces/{marketplace_id}`), an endpoint of the Plugins API in the Claude API. The Plugins API is offered to Claude Enterprise organizations only. Claude Platform (Claude Console) organizations cannot use it, and neither can organizations that have HIPAA readiness enabled. Marek should check each client's organization type and HIPAA readiness setting before he promises the feature, and leave the marketplace lookup out of the tooling for the second and third clients.